The last funnel analysis that crossed Kwame's desk was a huge table slicing signups every possible way, and nobody on his mobile team could tell which cell mattered. He wants one answer he can take to engineering.

When asking Claude Cowork for a metrics narrative, Kwame should name the segments to try, that is, the ways of splitting users. A list like "plan, platform, and signup source" gives Claude a search order for isolating the cause. The narrative then points to the one segment that explains most of the move, rather than presenting a grid of every cut. In his prompt the instruction reads:

```
Segment by plan, platform, and signup source until you've isolated the driver
```

The driver here is the segment that accounts for most of the change in the metric.